A continuous-improvement engineer wants to know whether a gearbox that "sounded rough" on test fits a pattern, and he hands the report on for cause analysis. In Anthropic's Claude for Manufacturing plugin, the `root-cause-capa` skill consumes what the ncr-writeup skill produces, and it needs one flag before it tries anything:

```
is_subjective: true
```

The ncr-writeup skill sets this flag on findings that rest on observation with no measurable requirement cited. The flag matters because `root-cause-capa` cannot run a computed pattern check against a characteristic that was never measured, and it needs to be told so up front instead of discovering it. With the gearbox report flagged, `root-cause-capa` knows from the start that the rough sound offers no measurement to compute against.